`name` and `model` are the two required fields of `agents.create()` in Claude Managed Agents. `name` is a human-readable string of 1 to 256 characters. `model` takes either a bare Claude model ID string or an object that accepts `id`, `speed`, `effort` and `inference_geo`. This TypeScript SDK call uses the string form:

```ts
const agent = await client.beta.agents.create({
  name: "Coding Assistant",
  model: "claude-opus-5-6",
});
```